# Style guide entry: labeling Claude sign-in across a product's screens

**Scope.** This entry covers the Claude sign-in button from Claude Platform OAuth in our language-learning app. The service is in beta: its behavior can change, and it might not be suitable for production use.

**Placement.** Put the button next to the other sign-in options on the screen. Its `href` is the route on our back end that starts the sign-in, which Anthropic's sample names `/auth/claude`.

**Wording.** Any listed phrase is allowed, so the assignments below are our own house choices and not platform rules.

| Screen | Label we use |
|---|---|
| New learner registration | Sign up with Claude |
| Returning learner page | Log in with Claude |
| Header menu | Sign in with Claude |
| Combined page for new and returning learners | Continue with Claude |

A writer who prefers "Continue with Claude" on every screen may use it everywhere, since none of the four phrases is tied to a particular screen. Two more sign-in phrases are also listed: "Link your Claude account" and "Link your Claude identity".

**Look.** The sign-in button has the same design as the other Claude button, the one for Linked billing, whose label is "Link your Claude organization". Comparing the two HTML samples shows just two differences, visible here with the identical logo markup replaced by a comment:

```html
<a class="claude-button" href="/auth/claude">
  <!-- Claude logo svg -->
  Sign in with Claude
</a>

<a class="claude-button" href="/claude/billing/link">
  <!-- Claude logo svg -->
  Link your Claude organization
</a>
```

Since appearance does not separate the two buttons, the label is what tells a learner which action a click begins. Writers therefore confirm the `href` with an engineer whenever they change a label.